Out of habit, Hana copied the clone address that she uses in her terminal, an SSH string ending in `.git`, to get her project's code into an agent's container. Claude Managed Agents (beta `managed-agents-2026-04-01`) provides the `github_repository` session resource for this, and it clones the repository into the container at session start. Its `url` takes the plain `https://github.com/{owner}/{repo}` form, with no `.git` suffix and no SSH form.

In the Python SDK, a correct entry in the `resources` list of `client.beta.sessions.create` looks like this, where `GH_TOKEN` holds a GitHub token:

```python
{
    "type": "github_repository",
    "url": "https://github.com/anthropics/claude-cookbooks",
    "authorization_token": GH_TOKEN,
    "checkout": {"type": "branch", "name": "main"},
}
```

Hana substitutes her own owner and repository name. She runs the session on an Anthropic-hosted `anthropic_cloud` environment, because self-hosted sandboxes don't clone GitHub repositories.